# Following one business rule from legacy code to proof

This trace follows a single critical rule through the Code Modernization plugin for Claude Code.

**Extraction.** `modernize-extract-rules <name>` writes the rule as a testable card in Given/When/Then form. The card cites its origin with `file:line` references, and a second agent checks it again.

**Review.** If the rule looks wrong, a person confirms or corrects it with `modernize-review <name>`, or card by card with `/modernize-review-pane` when the live pane is on. The person's answer passes into the plan and the build.

**Coverage in the proof.** Because the rule is critical, rated P0, `modernize-verify` looks for a test that names it, ran, and passed. Should the only test naming it be skipped or still pending, the proof marks the rule "named, not run". The folder holding the tests, if it has no code of its own, is shown as tooling and is given no verdict.

**Beyond the chosen cases.** A passing test may cover only the inputs the model selected. To expose that, verification makes up ten or more inputs that nobody used, covering boundary values, empty input, huge input and unusual ordering, and adding malformed records when the user requested exact behavior with quirks included. Old and new code are compared again on these.

**Checking the checkers.** Finally, the plugin confirms that failure is possible. It inserts a deliberate one-line break, called the canary, which has to turn tests red. It also changes one byte of an output to test the comparison itself.